**Q: I was poking around my `siege` run folder and found a `.partial.md` file with what looks like half a proof in it. The judge counts that as a result, just a shorter one, doesn't it?**

It does not. In the math-proof plugin's `siege` skill for Claude Code, a query marked "partial" in `DIR/index.md` (DIR is the run directory) has a `DIR/…_q{k}.partial.md` file. It holds the unfinished, unverified notes of an engine, the worker answering that query, that was cut off. The briefs for the judge's draft and refine steps treat such notes as leads only, with nothing in them established. A finished answer file instead closes with an "=== END OF ANSWER … ===" line, which both briefs describe as bookkeeping, not mathematics.